An access report at a book publisher joins two tables: which named access sets exist for Claude in Slack, and which channels each reaches. The editorial and rights departments have separate workspaces, and they recently began sharing a translations channel.

The report is built on the Claude Tag API, a beta for Claude Enterprise organizations only. It calls List Bundles, lists each Bundle's targets, and matches every `slch_` ID to a channel and every `slws_` ID to a workspace and that workspace's channels. A Bundle is a named set of access such as connectors and repositories; targets are its channel and workspace attachments.

Sharing is a factor this join ignores. When a channel is shared with another workspace, the set of Bundles that apply in it changes. The developer should mark shared channels like the translations one and review their access separately, repeating the review whenever sharing changes.